**How many branches does a sandbox error handler need?**

Five cases cover shell commands and five cover file operations in the Claude API code execution tool, with four in common. The shared cases are a temporary outage (`unavailable`), a call running past the maximum time (`execution_time_exceeded`), bad parameters (`invalid_tool_input`) and a rate limit (`too_many_requests`). Bash alone can report output beyond the maximum size, as `output_file_too_large`. Only the text editor can report viewing or editing a nonexistent file, as `file_not_found`. That makes six distinct codes.